With no real activity to compare, the decision table still needs something on the stored side for an attestation that the Compliance API's Security posture endpoint shows. The daily check supplies a record copied from the response entry and labeled as having no activity. It is read as an `attested` activity at that `attested_at`, and its value is the one that pairs with its `status`, if there is one. Its `status` and `state` are updated whenever a run shows the attestation. That record is the row 10 placeholder.